An insurance-claims software team is writing a runbook for removing a departed carrier completely. The carrier used Enterprise Frontier Safeguards (EFS) on Claude Platform, and its user profile has a linked workspace. The runbook needs five steps in this order:

1. Stop every request that carries the user profile ID, have the carrier respond to open Safety Cases, and wait until they close.
2. Download the files and results that are needed, and delete those that must be erased.
3. Archive each linked workspace, following the steps for an attached user profile. This detaches the workspace's bucket.
4. Wait 3 hours if a bucket was attached. The API refuses the delete until then.
5. Send the delete request for the user profile.

Step 2 precedes step 3 because archiving can't be undone and blocks later downloads and deletions.